**Q: We built our own extension for Claude Desktop and I uploaded it, but it isn't enabled for the team. What did I miss?**

Probably the last step, since uploading and allowlisting are separate actions. For Owners and Primary Owners on Team and Enterprise plans, deploying a custom desktop extension goes like this. In Organization settings > Connectors > Desktop, click "Add custom extension" and select the `.mcpb` file (an MCP Bundle) in the file picker. The extension shows up under Custom team extensions. Then click "..." and "Add to team", which adds it to your desktop extension allowlist and enables it for your team. Before uploading, make sure the `name` field in its `manifest.json` doesn't overlap with any existing MCPB.